# Decision guide: can this Opus deployment use compaction with preserved thinking?

Use these questions for an application on Claude Opus 5.5 or Claude Opus 5.6 that has the Messages API summarize older messages (compaction) and sends back thinking blocks from the turns it keeps.

**1. Is the team prepared to use a beta feature?**
Compaction and preserved thinking are in beta and limited to select Claude models. Access comes through a beta header, which is how developers reach experimental features and new model capabilities before these join the standard API. The required one is `compact-2026-09-04`. In the Python SDK, it goes in the `betas` argument of `client.beta.messages.create`:

```python
betas=["compact-2026-09-04"]
```

Setting `thinking.block_binding.prefix_mismatch_behavior`, which controls what happens to a thinking block that no longer matches its conversation, takes a second header, `thinking-binding-controls-2026-08-01`.

**2. Which Opus version is it?**

- *Claude Opus 5.5:* every platform lists it, namely the Claude API, Claude Models on Google Cloud (Google managed), both Microsoft Foundry hosting options, Amazon Bedrock and Claude Platform on AWS. No further platform check is needed.
- *Claude Opus 5.6:* continue to question 3.

**3. Where will Claude Opus 5.6 run?**

- *Claude API, Google Cloud (Google managed), Microsoft Foundry (hosted on Anthropic) or Claude Platform on AWS:* it is listed.
- *Amazon Bedrock:* it is not listed. To stay on AWS with Claude Opus 5.6, use Claude Platform on AWS. The same advice covers Claude Sonnet 5.6 and Claude Fable 5.2, which Claude Platform on AWS lists and Bedrock does not.
- *Microsoft Foundry (hosted on Azure):* it is not listed. Claude Opus 5.5 is the only Opus version there.